`client.beta.sessions.events.stream(session.id)` opens the event stream of a Claude Managed Agents session (beta). In a Python client that follows dynamic workflow runs in a multiagent session, this call comes first. The task goes out afterward, inside the `with` block, as a `user.message` event passed to `client.beta.sessions.events.send`. Here `task` holds the text of the request.

```python
with client.beta.sessions.events.stream(session.id) as stream:
    client.beta.sessions.events.send(
        session.id,
        events=[{"type": "user.message", "content": [{"type": "text", "text": task}]}],
    )
    for event in stream:
        ...
```